**Where is `delete` for memory versions?**

*I've been looking for `memory_versions().delete(...)` in the Anthropic Rust SDK. Surely it exists?*

It doesn't. The beta client `client.beta().memory_stores().memory_versions()` has only three methods, `retrieve`, `list` and `redact`. No method creates, updates or deletes a memory version.

The one `POST` operation available on a version is redaction. Call `client.beta().memory_stores().memory_versions().redact(MemoryVersionRedactParams)`, which sends this request:

```
POST /v1/memory_stores/{memory_store_id}/memory_versions/{memory_version_id}/redact
```

The path identifies the memory store and the version to redact. Awaiting the call returns a `BetaManagedAgentsMemoryVersion`, the same type that `retrieve` returns.